Gabriel's weekly dependency report finishes with a green check in CI, yet the part that Claude delegated to a helper agent is absent. Nothing in the answer says why.

The job runs `claude -p`, Claude Code's non-interactive mode, and exit code 0 doesn't prove that a background subagent completed. Gabriel should look in stderr for a line that starts with `Background tasks still running`. That line means Claude Code reached its 10-minute cap on waiting for background work and stopped the work that the line names.

Raising the `CLAUDE_CODE_PRINT_BG_WAIT_CEILING_MS` environment variable makes the run wait longer. The value is in milliseconds, so this allows 30 minutes:

```bash
CLAUDE_CODE_PRINT_BG_WAIT_CEILING_MS=1800000 claude -p "<prompt>"
```